**Is the vendor-check skill in Anthropic's legal plugin just an onboarding tool? We have mostly long-standing suppliers, so I assumed it wouldn't apply to us.**

It applies to existing suppliers as well. The vendor-check skill in Anthropic's Legal Productivity Plugin names three kinds of situation in its description. One is onboarding or renewing a vendor, so renewals are covered along with new relationships. Another is needing a consolidated view of what is signed and what is missing, with MSA, DPA and SOW agreements given as examples. The third is checking for approaching expirations and for surviving obligations, meaning duties that can outlast an agreement's expiry. Renewals, expirations and surviving obligations all concern vendors that a team already has agreements with.